A dental supply distributor is handing its reorder assistant to a new owner. The handover checklist has three items: wipe the outdated summary text, remove the old group's tag, and restore the default for multi-agent jobs. The developer drafted three separate requests.

One update in Claude Managed Agents (beta, header `managed-agents-2026-04-01`) can do all of it. In Python:

```python
cleared_agent = client.beta.agents.update(
    agent.id,
    description=None,
    metadata={"team": None},
    multiagent={"type": "multiagent_20261001", "workflows": None},
)

print(f"Description: {cleared_agent.description}")
```

Each `None` acts differently. On `description` it clears the field. On the `team` key it deletes that key from `metadata`, leaving other keys intact. On `workflows` it resets the setting to its default, which turns dynamic workflows on. Because the call omits `version`, it applies whatever the agent's current version is.